An investment professional who wants to see deals screened, diligence carried out, a portfolio monitored and reports prepared with Claude can watch each of these workflows demonstrated. The demonstrations rely on Claude Cowork together with the Office Agents, which cover four applications: Excel, PowerPoint, Word and Outlook. They make up part of Anthropic's on-demand session for private-markets firms, "Claude for Investing Teams."